**Will my pins and sections show up in the Claude iPhone app?**

I spent a happy hour organizing the new sidebar on my laptop. Does any of that carry over to my phone?

**Answer:** It may. If you have Claude's new look (the beta layout for the web and Claude Desktop), the side menu in Claude for iOS on iPhone and iPad can show your pins and sections, meaning your groups under custom headings, in the same order. You need iOS 26 or later and the latest version of the app, and the menu is rolling out gradually. Expect two differences. Pinned connector apps don't appear in the iOS menu, and if you unpin an older project there, you may need to unpin it on the web too.